Two days before a book club's first online meeting, the volunteer who runs its website realizes she never configured the server settings that Zoom's advanced browser features need. Will members still be able to join?

They will. The Zoom plugin in Anthropic's knowledge-work-plugins repository notes that SharedArrayBuffer, the web API that enables shared memory in JavaScript, is not required for basic meeting functionality or for WebRTC in the Zoom Meeting SDK for Web. The SDK works without it, with limited features. Video is limited to standard definition, gallery view may show fewer participants, virtual backgrounds are unavailable, and some performance features are degraded.

The volunteer can hold the meeting under those limits. When she wants HD sending or virtual backgrounds later, she can enable cross-origin isolation, the condition that SharedArrayBuffer requires.